Self-managed sandboxed execution and client-side direct execution are the two self-hosted ways to implement programmatic tool calling, in which Claude calls tools from code. Each gives the developer full control over the environment, and they part ways on cost and risk. The client-side approach needs minimal re-architecting of the application, but it runs untrusted code outside of a sandbox. The self-managed sandbox makes the pattern safe on your own infrastructure, but it is complex to build and maintain.